`AnthropicAws` (TypeScript), `AnthropicAwsClient` (C#) and `AwsBackend` (Java) are language-specific names for the SDK client that connects to Claude Platform on AWS. The same client is `AnthropicAWS` in Python, `anthropicaws.NewClient()` in Go, `Anthropic\Aws\Client` in PHP, `Anthropic::AWSClient` in Ruby and `aws::Client` in Rust. It is in beta. It signs requests with AWS Signature Version 4 (SigV4), constructs the base URL from the region, and handles the `anthropic-workspace-id` header, which identifies the workspace a request targets.